**Q: My build box has Go 1.25. Good enough to compile Anthropic's `ant` CLI from source for a Managed Agents worker?**

No, installing from source requires Go 1.26.11 or later. After upgrading, run the install and add Go's bin directory, where the binary lands, to `PATH` if it's missing:

```bash
go install github.com/anthropics/anthropic-cli/v2/cmd/ant@latest
export PATH="$PATH:$(go env GOPATH)/bin"
```

If you'd rather leave Go alone, two other installers exist. On macOS, Linux or WSL (Windows Subsystem for Linux), use `curl -fsSL https://platform.claude.com/install/ant.sh | sh`. On macOS, Homebrew works too: `brew install anthropics/tap/ant`. Whichever route you take, `ant --version` confirms the installation. The CLI includes the prebuilt worker for Claude Managed Agents self-hosted sandboxes, which are in beta.